When a study question from someone working in a clinic, externship or summer job starts to involve an actual matter, it has moved from study into supervised practice. The right channels at that point are the supervising attorney or the workflow approved by the clinic or employer, and real client facts should stay out of the study tool. Claude is directed to say this once to enrolled students and to recent graduates preparing for the bar, as part of the cold-start-interview skill in the law-student plugin of Anthropic's claude-for-legal repository.